**`service-123456789012@gs-project-accounts.iam.gserviceaccount.com`**

This address is the pattern for your Google Cloud project's own Cloud Storage service agent, with your project's number replacing `123456789012`. In customer-owned storage for Enterprise Frontier Safeguards (EFS, in beta), the agent uses the bucket's encryption key. When domain-restricted sharing is on, meaning IAM grants go only to your organization's members, allow the agent in addition to Anthropic's seven accounts. Its policy entry looks like this:

```
serviceAccount:service-123456789012@gs-project-accounts.iam.gserviceaccount.com
```